**Q: Is the budget on a Claude Managed Agents deployment one pot that all its sessions draw from? And if one runs dry, do I start it over?**

No on both counts. A deployment takes the budget you set and applies that same budget to each session it starts, so the amount is a per-session cap. With "500" (amounts are in cents, so $5), every session the deployment starts gets a $5 cap on its list cost.

A session that reaches its cap pauses and reports `stop_reason: budget_reached`. To continue the work, raise that session's budget, and the session resumes. Because the budget limits each session individually, use a workspace spend limit as the final backstop on spend.